A risk that does not appear in a binder dossier's flag lists may still be present, since absence from those lists is not evidence of absence. Everything the dossier does not cover is listed in its section 9, titled "Not checked". Both points make up the scope caveat in the honest-limits reference of binder-gauntlet, Anthropic's skill in the life-sciences repository for designing and checking de novo miniprotein binders.